**Am I right that with the Bitmovin connector I can watch a stream play inside the Claude conversation, and see charts there too?**

Yes. Bitmovin's listing in the Claude marketplace says the connector uses MCP Apps for both. It visualizes QoE (quality of experience) and ad metrics through interactive charts, and it streams playback in either DASH or HLS, two video streaming formats, directly in the chat. The listing words it this way: "With MCP Apps, visualize QoE and ad metrics through interactive charts and stream DASH or HLS playback directly in the chat."